Which model a request names has no bearing on whether it is covered; what counts is that it goes to the Messages API in a workspace configured for the offering. What a Claude Platform feature stores for its own use is a different matter and stays uncovered even within a Messages API request. A Files API upload, a Batch API result, a Claude Managed Agents session, or a code execution container would each be left out. These boundaries define Enterprise Frontier Safeguards (EFS), Anthropic's beta Zero Data Retention offering.